Prompt caching needs no setup in an app built on Claude for Foundation Models, the beta Swift package that makes Claude a server-side model in Apple's Foundation Models framework. The package applies it automatically. A model created as below has no caching argument, and prompt caching is still applied:

```swift
ClaudeLanguageModel(name: .sonnet5, auth: .apiKey("YOUR_API_KEY"))
```

The `.apiKey` mode shown here is for development only, because anyone can extract the key from a shipped app. App Attest or a proxy should replace it before release.